A deny or ask rule in Claude Code that consists of the bare name `Artifact`, with no parentheses after it, reaches beyond the `Artifact` tool itself. It stays in force when Claude works with artifacts (private, interactive claude.ai pages) through another set of tools that can publish them, update them, and read them. Those tools have names matching `mcp__claude-artifacts__*`.